**One client or two for different retry policies?**

*Our service shares a single client from the Anthropic Go SDK. Most calls should fail fast, but one endpoint should try harder. Must I build a second client?*

One client is enough, because `option.WithMaxRetries()` is accepted in two places. Given to `anthropic.NewClient(...)`, it becomes the default for all requests made through that client. Appended after the params of an individual method call, it wins over the client's value for that request only.

```go
client := anthropic.NewClient(option.WithMaxRetries(0))

message, err := client.Messages.New(
	context.TODO(),
	anthropic.MessageNewParams{
		MaxTokens: 1024,
		Messages: []anthropic.MessageParam{
			anthropic.NewUserMessage(anthropic.NewTextBlock("Summarize this order")),
		},
		Model: anthropic.ModelClaudeOpus5_6,
	},
	option.WithMaxRetries(5),
)
```

Here the call shown may be retried up to five times, while other calls on `client` get no retries.